**Reaching the company server from an unmanaged laptop**

Arjun works at a twelve-person startup with no device management and no administrator-deployed settings. The CTO set up an internal server for Claude Code sign-in, and Arjun needs to connect to it.

The server is a Claude apps gateway, a self-hosted service that signs developers in through the corporate identity provider. On a machine with no managed settings, each developer can name it in their own user settings file, `~/.claude/settings.json`. This requires Claude Code v2.1.295 or later.

```json
{
  "forceLoginMethod": "gateway",
  "forceLoginGatewayUrl": "https://claude-gateway.internal.example.com"
}
```

Arjun runs `/login`, the **Cloud gateway** screen opens on that address, and he presses Enter. The first-connect TLS fingerprint prompt still appears.

Committing the keys to a repository won't work, because Claude Code doesn't read them from a project's `.claude/settings.json` or `.claude/settings.local.json`. An administrator's managed settings, if they later reach the machine, also turn these user keys off.